Anthropic's guide "Using LLMs to secure source code", dated May 27, 2026, states one primary takeaway: "discovery is now straightforward to parallelize, and the bottleneck has shifted to verification, triage, and patching." Anthropic drew this conclusion from working with security teams to find and fix vulnerabilities in those teams' own code and in open source software. The guide covers how to do this work with Claude Opus.